During a curriculum meeting, a colleague mentioned "the four Ds" of working with AI and moved on. Helen, a writing instructor, jotted down her guesses afterward (design? data? drafting?) and wanted the real list before the next meeting.

Her colleague meant the 4D AI Fluency framework, which Claude Academy's AI Fluency courses use. The four parts are delegation, description, discernment, and diligence. Two courses in the Claude for higher education collection apply it. AI Fluency for educators helps faculty, instructional designers, and education leaders use the framework in course design, learning materials, and teaching practice. AI Fluency for students applies the same four parts to student life. Since Helen teaches, the educators' course is the one that suits her, and she can recommend the student course to her classes.